**How does Atlassian serve Claude under the hood? Curious about the routing layer and compute.**

Claude runs on an internal AI platform that Atlassian built to serve models across its products. Anthropic's Atlassian case study describes its center as an AI model gateway built on Gemini Enterprise Agent Platform (formerly Vertex AI), the primary routing path that manages and interconnects AI workloads across providers. Atlassian scales this on Google Kubernetes Engine, alongside Google Cloud's GPUs and TPUs. Sherif Mansour, Atlassian's Head of AI, said that "you cannot use one tool for everything," and that working with Google Cloud and Anthropic lets Atlassian automatically route the right workload to the right model.